A request that the API accepts can still lose a result. An application stores a turn-ending reply that had no content blocks, then adds the finished job's `tool_result` after it. The Claude Messages API does not reject this history, but Claude might respond by calling `wait` and leave the outcome unreported. The fix when using async tools is to keep the empty response out of `messages`.